**Q: What did Comcast actually find with Claude Mythos, and how much code was it looking at?**

Comcast, a global media and technology company, used Claude Mythos Preview to identify a critical authentication vulnerability in a public-facing platform. The assessment in which it surfaced covered 258 business-critical systems and approximately 170 million lines of code. The issue could have allowed an attacker to bypass authentication controls, and it was remediated before any evidence of exploitation was observed. Anthropic reported these details on October 6, 2026, in an article about Comcast's participation in Project Glasswing, its limited access program for defenders of critical infrastructure.